The eval-audit-and-sweep skill in Anthropic's cwc-workshops repository specifies how Claude should ask about model access before a sweep. All three model families are pre-selected by default, and the question is phrased as "deselect any model you don't have API access to" rather than "which do you want." The sweep grid is the full cross-product of every model the user can call and all applicable parameter dimensions, and Claude is told not to invite the user to trim it.